A mobile developer, Kenji, reports that Claude Code shows `Auto mode couldn't check this action` when he works through the company's LLM gateway. Sofia, who operates the gateway, has a long list of headers and fields she could inspect and wants a starting point.

For this message, the `tool_use` IDs in the response come first. Auto mode's server-side checks need the gateway to pass those IDs through with the same values. Sofia tests a session on Claude Code v2.1.345 or later, since earlier versions can miss a gateway that changes tool-use IDs. In the gateway's logs for that session, she finds the first request that arrived with a `safeguards` field and compares its response on both sides of the gateway. If the `tool_use` IDs differ, she changes the gateway to pass them through, then restarts Claude Code and retests.